**Scope of `--transform` on list endpoints**

`--transform` applies a GJSON path, an expression that selects fields from JSON, to the response an `ant` CLI command receives from the Claude API. List endpoints get it once per item, so the path describes one item rather than the envelope around them. `--format raw` is the exception and applies the path to the whole page.

```sh
ant beta:agents list --transform id --format jsonl
```

At a terminal with no `--format`, a list opens the interactive `explore` view, which ignores `--transform`.